**Our router picks among Fable, Opus, Sonnet and Haiku, and trims long chats with keep-tail compaction. Would switching from the Claude API to Claude Platform on AWS cost us any of them?**

None in those four families. Keep-tail compaction, in beta with the header `compact-2026-09-04`, summarizes earlier turns and sends the recent ones unchanged after the summary. Claude Platform on AWS lists it for the same Fable, Opus, Sonnet and Haiku models as the Claude API:

- Claude Fable 5.2, 5.1 and 5
- Claude Opus 5.6, 5.5, 5, 4.8, 4.7 and 4.6
- Claude Sonnet 5.6, 5.5, 5 and 4.6
- Claude Haiku 5.5

The difference is Mythos: the Claude API lists four Claude Mythos models for this feature, and Claude Platform on AWS lists none.